`output-300k-2026-03-24` is a beta header for the Message Batches API that allows up to 300k output tokens. It applies to Claude Opus 5.5, Claude Opus 5, Claude Sonnet 5.5, Claude Sonnet 5, Claude Haiku 5.5, Claude Opus 4.8, Claude Opus 4.7, Claude Opus 4.6 and Claude Sonnet 4.6. Claude Mythos 5.2 does not appear in that list of supported models; its stated max output is 128K tokens, the synchronous Messages API limit.